**`memoryStores.get` on Claude Models on Google Cloud (Anthropic managed)**

`memoryStores.get` is the Google Cloud IAM permission for reading a memory store on Claude Models on Google Cloud (Anthropic managed). It reaches beyond the store object to the memories inside it and to the version history:

```
GET /v1/memory_stores/{memory_store_id}
GET /v1/memory_stores/{memory_store_id}/memories
GET /v1/memory_stores/{memory_store_id}/memories/{memory_id}
GET /v1/memory_stores/{memory_store_id}/memory_versions
GET /v1/memory_stores/{memory_store_id}/memory_versions/{memory_version_id}
```

All three predefined roles include it: `roles/claude.admin`, `roles/claude.user` and `roles/claude.viewer`. A Viewer grant therefore exposes a store's memories and memory versions.